An orthopedic surgeon is the investigator in a study of an experimental implant. One of his participants has a harmful effect from the device that nobody anticipated, and he needs to know whom to inform and how long he has.

The FDA clinical protocol template in Anthropic's clinical-trial-protocol skill notes that an unanticipated adverse device effect could be considered a serious adverse event (SAE). For Investigational Device Exemption (IDE) studies, it cites 21 CFR 812.150(a)(1). The investigator shall submit a report of any unanticipated adverse device effect occurring during an investigation to two recipients, the sponsor and the reviewing Institutional Review Board (IRB). The report is due as soon as possible, and in no event later than 10 working days after the investigator first learns of the effect. The surgeon counts working days from when he first learned of it and sends the report to both.